**Q: Pulse trend, claude-for-manufacturing: a day with no record at all. What's displayed?**

A gap labelled *no run for this day*. The `morning-plant-pulse` skill stores one pulse day record per site per production day, and its contract covers the case where a day in the window has none. The contract treats that as different from a record that exists with `data_complete: false`. In that second case a run did write a record, so the reader has fields to work with: null metrics are plotted as gaps labelled *not computed* with the reason from `gaps`, and non-null metrics are plotted and marked partial. With no record, there is only the gap and its *no run for this day* label.